MCP servers exposed through an MCP tunnel on Claude Platform (research preview) can be used in two ways once the tunnel stack is up: called from the Messages API, or added to an agent during creation of a Claude Managed Agents session. The agent route runs through the Claude Console, with the tunnel's own workspace selected in the sidebar. It begins with **Create session** on the Sessions page, at `platform.claude.com/sessions`.